A support lead at a bicycle shop wants a helper app that browses whole email conversations in Zoom Mail, bins the finished ones and brings back any binned by mistake. Zoom Mail exposes these conversations as threads. The granular scopes reference in the partner-built Zoom plugin (Anthropic's knowledge-work-plugins repository) gives a separate granular OAuth scope, or per-endpoint permission name, for each thread operation:

```
email:read:thread           get a thread
email:read:list_threads     list threads
email:write:thread          update a thread
email:delete:thread         delete a thread
email:write:trash_thread    move to TRASH
email:write:untrash_thread  move out of TRASH
```

All six also come in an `:admin` variant, such as `email:write:trash_thread:admin`. Moving a thread into TRASH and out again uses two different `write` scopes, both distinct from the `delete` scope, so the bin and restore features map to `email:write:trash_thread` and `email:write:untrash_thread`.